A value such as `wrkspc_01JwQvzr7rXLA5AGx3HKfFUJ` in Claude Platform data identifies a workspace, one of the divisions that an organization uses to separate projects, environments, or teams. It may belong to a workspace that someone created, or to the organization's default workspace, since the default one receives an ID like all the others. The shared marker at the start of these identifiers is the prefix `wrkspc_`.